**Q: In my Managed Agents session on Amazon Bedrock, a child thread posted `session.thread_status_rescheduled`. Did it die?**

It's still alive. In the beta Managed Agents API on Amazon Bedrock, `session.thread_status_rescheduled` tells you the thread ran into a transient error and is retrying automatically. The event that marks the end of a thread is `session.thread_status_terminated`: that thread has terminated and will take no further input.

Each of the two events is written to the stream of the thread it describes. When the thread is a child thread, the event is also cross-posted to the primary stream, so you see a child's status there too. To list only these two types, filter List Events:

```
GET /anthropic/v1/sessions/{session_id}/events?types[]=session.thread_status_terminated&types[]=session.thread_status_rescheduled
```